`ant apply` takes agent and environment definitions that live as files under version control and syncs them with Claude Managed Agents (beta). It is the recommended way to manage both kinds of object, ahead of creating them from application code. SDK calls such as Rust's `client.beta().agents().create(params)` and `client.beta().environments().create(params)` remain available, but they are meant for cases where creation has to happen in code.